**Prompt or Skill? How do I decide where my instructions for Claude should go?**

Ask whether the guidance is for one task or for many. A prompt is a conversation-level instruction, and it suits one-off tasks such as "summarize this memo in three bullets." Agent Skills, Claude's reusable packages of instructions and resources, load on demand instead. If you notice yourself retyping the same formatting rules or review checklist at the start of conversation after conversation, move that text into a Skill. Claude then loads the guidance when a request calls for it, and you no longer have to repeat it across conversations.